Every version of a Claude-powered product description writer shows a perfect headline score, although reviewers can see quality moving. The top number turns out to be a check that the output parses, which always passes.

In reports from the `/claude-api build-eval` workflow, the headline metric is chosen from the `metrics` list in `.claude/hillclimb/<flow>/_state.json`. It is the first entry with `kind: "binary"`, or the first entry overall when none is binary. The Summary tab, the lite report, the trajectory file and `--verify` all track this one metric.

The metric the team cares about should therefore be listed first, and a constant format check should not lead. Since the rule looks for a binary entry before falling back to position, a binary format check would still become the headline if it were the only binary metric declared.